`templates/settings.json` is how the Claude Code Migration Kit bans expensive operations by configuration rather than by request. The human copies it to the target repo's `.claude/settings.json` before prompt 03, because the Step 2 pilot needs its denies (the bans on those operations) to be live. The denies remain active through Step 4, which is prompt 05, and the test denies are re-activated for Step 6's fix loops. Details are in `templates/settings.README.md`.